**Terraform apply and CloudFormation redeploy after role removal**

A Terraform apply, run after you removed the IAM roles of a customer-owned Amazon S3 bucket, creates those roles again. A CloudFormation redeploy has no equivalent effect: deploying the template a second time doesn't give Anthropic its access back. For Enterprise Frontier Safeguards (EFS, beta) storage that was set up with CloudFormation, contact your Anthropic account team before selecting the bucket for a Claude workspace again.